Halfway through a Terraform-heavy afternoon, a platform engineer at a logistics tracking company decides the Claude integration should use an encryption key her own team controls in Google Cloud. She assumes she can begin in the Claude Console right away.

The feature she wants is customer-managed encryption keys (CMEK), which Claude Models on Google Cloud (Anthropic managed) supports with Google Cloud KMS keys. The first step is a conversation: she contacts her Anthropic account representative to turn on CMEK for the Anthropic organization that account setup created for the project.

Once CMEK is on, she opens the Claude Console and follows the guide "Set up CMEK with Google Cloud KMS." It takes her through four actions on the key: create, add, verify and attach. For the parts done in the Claude Console, the instructions to follow are under that guide's **Claude Platform** tab.